`OutputConfig.Effort` has no single default across Claude models in the Anthropic C# SDK. The property sets the effort level, which controls thinking depth on Claude Opus 5.6, Claude Sonnet 5.6 and Claude Opus 5.5. When a request leaves it unset, those three models use `medium`. Claude Opus 5 is different: its default is `high`. A request that needs a particular level on any of the four models can state that level explicitly and avoid depending on the per-model default.